Picture lowering a nightly triage agent's cap from $10 to $5 while tonight's run is still in progress. Tonight's session stays at $10, and the $5 limit first applies to the next session the schedule fires. Changing the live session requires its own session update. This is how the `budget` field works on a Claude Managed Agents scheduled deployment (beta): an edit reaches the next fired session onward and leaves running sessions untouched.